**Session history and transcripts: kept until deletion**

Session history for Claude Managed Agents (beta), transcripts included, lives on Anthropic's servers and not in the sandbox. It remains there until you delete the session, because a session is a stateful resource. Three things limit it: the API keys for the workspace, the Developer and Admin roles in the Claude Console, and deletion of the session.